**Q: Claude Tag + Google Cloud APIs: which federated option, and is a service account mandatory?**

Pick the Google Cloud identity connection type in Claude Tag's Federated agent access. Google Cloud accepts Claude's signed identity token through a workload identity pool and issues an access token for the federated identity. A service account is optional: if you name one, the federated identity acts as that service account. This type fits when Claude should call Google Cloud APIs under an identity that you govern with IAM, so Google Cloud on your side decides what the agent may do. As with every connection type, your configuration has to check that the token belongs to your organization.